**My understanding is that Claude writes up a summary of each conversation after it ends, and that becomes its memory. Is that right, and can I make it save something specific?**

That isn't how it works. With memory turned on, Claude saves a set of individual topics while you chat, rather than summarizing conversations once they end. If you mention that a deadline moved, your next conversation already knows about it.

Claude does this saving on its own, but you can also direct it. Tell Claude to "remember this" and it saves the item directly, which suits something like a new launch date you want it to keep. You can review and edit your memory any time in Settings.